**Default values of `drawParticipant` in the Zoom Layers API**

`drawParticipant`, the Zoom Layers API method that places a participant's video, has these defaults in the Zoom plugin's reference (anthropics/knowledge-work-plugins). Both `x` and `y` are `"0px"`. Both `width` and `height` are `"100%"`, with the aspect ratio maintained. `zIndex` is `1`, and higher values stack on top. `cutout` (v5.9.3+) takes the context default. `cameraModeMirroring` (v5.13.5+), which mirrors video in camera mode, is `false`. This call overrides several of them:

```javascript
await zoomSdk.drawParticipant({
  participantUUID: myUUID,
  x: 0, y: 0,
  width: 1280, height: 720,
  zIndex: 1,
  cameraModeMirroring: true  // v5.13.5+
});
```